An activity log for a science-news digest lists each tool call in Claude's replies, and its author wants calls that ran on Anthropic's side labeled differently from calls that the app ran itself. The Claude API already marks the difference in the response.

When a server-executed tool such as web search runs, the response contains a block of type `server_tool_use`. Its `id` begins with `srvtoolu_`, a prefix that sets it apart from client tool calls, which arrive as `tool_use` blocks. The block also carries the tool's `name` and the `input` for the call:

```json
{
  "type": "server_tool_use",
  "id": "srvtoolu_01A2B3C4D5E6F7G8H9",
  "name": "web_search",
  "input": { "query": "latest quantum computing breakthroughs" }
}
```

The digest's logger can check `type` or the `srvtoolu_` prefix, tag the entry as server-run, and display `input` to show which query was searched.